Someone building an event planning agent wrote a system prompt telling the fast model to "send a specific question" whenever it consults the stronger model. In the logs, every consultation shows empty arguments, and he suspects a bug. The agent uses the advisor tool of the Claude Messages API (beta header `advisor-tool-2026-03-01`), and the empty object is by design:

```json
{"type": "server_tool_use", "id": "srvtoolu_abc123", "name": "advisor", "input": {}}
```

The `input` field never holds anything, so the executor (the working model) has no way to hand the advisor a question through it. The executor only signals when to consult, and the server assembles the advisor's view from the transcript. That transcript includes the system prompt, tool definitions, earlier turns, tool results and the executor's text so far in the turn. Details such as venue limits belong there. Content found only in thinking blocks might not reach the advisor.